Fixing an issue, writing the commit message and opening a pull request with a summary are three steps that can be handed off together. A developer who types "fix [issue], write a conventional commit, and open a PR with a summary," with the real issue filled in, is asking for the whole sequence at once. Claude Code, Anthropic's AI coding agent, carries that one request from the fix through to the opened PR.